A tool's output does not travel to Claude alone. It comes last in a `messages` array that begins with the original question and continues with an `assistant` message containing the `thinking` and `tool_use` blocks from Claude's response. The `model`, `max_tokens` and `tools` fields of the earlier request are sent again too. Together these form the second request of a tool loop on the Claude Messages API, whose `messages` field looks like this:

```json
"messages": [
  { "role": "user", "content": "What should I pack for Lands End today?" },
  {
    "role": "assistant",
    "content": [
      { "type": "thinking", "thinking": "", "signature": "EosnCkYICxIMMb3L" },
      {
        "type": "tool_use",
        "id": "toolu_01T1x1fJ34qAmk2tNTrN7Up6",
        "name": "get_weather",
        "input": { "city": "San Francisco" }
      }
    ]
  },
  {
    "role": "user",
    "content": [
      {
        "type": "tool_result",
        "tool_use_id": "toolu_01T1x1fJ34qAmk2tNTrN7Up6",
        "content": "Morning fog, then sun. High of 64°F, wind 15 mph."
      }
    ]
  }
]
```